**LISI scores in Python for a cross-system integration: which calls?**

The sysVI batch-correction reference in the scvi-tools skill (bio-research plugin, anthropics/knowledge-work-plugins) imports `lisi` from scib-metrics to compute the Local Inverse Simpson's Index. Batch LISI comes from `lisi.ilisi_graph` with the `system` column as the batch key. Cell type LISI comes from `lisi.clisi_graph` with `cell_type` as the label key. Both read the integrated embedding `X_integrated`, and the reference prints the mean of each result.

```python
from scib_metrics import lisi

batch_lisi = lisi.ilisi_graph(adata, batch_key="system", use_rep="X_integrated")
ct_lisi = lisi.clisi_graph(adata, label_key="cell_type", use_rep="X_integrated")

print(f"Batch LISI: {batch_lisi.mean():.3f}")
print(f"Cell type LISI: {ct_lisi.mean():.3f}")
```